**If my Claude agent gets the right answer, doesn't that prove it used the lookup tool properly? My eval cases ask about capital cities and well-known software libraries.**

It doesn't prove that. When a case concerns a real, named entity, the model may answer from parametric memory, meaning knowledge it absorbed in training, and never do the retrieval or tool work you meant to test. The case passes while the skill goes unmeasured.

For each case, ask whether a well-read model could produce the answer with no tool at all. If it could, swap the subject for something obscure or synthetic, such as an invented library whose details exist only in the data your tool returns. The subject needs to be unfamiliar enough that recall alone can't carry the case.